**Q: Why does the Claude for Manufacturing time interview want to know whether we subtract breaks and changeovers from scheduled hours? Seems fussy.**

Because that answer defines planned production time, the denominator of OEE (overall equipment effectiveness) availability. Planned production time is scheduled shift hours minus whatever the plant chooses to exclude, which might be planned maintenance windows, breaks or scheduled changeovers. Change what is subtracted and the availability percentage changes with it. The plugin's `time-config.md` reference uses 62% as its example: the definition decides whether that figure is a maintenance problem or a definitional artifact. Claude asks the question for each site during onboarding.